`"defer"` can be returned more than once by a Claude Code `PreToolUse` hook: if the answer isn't ready when the `claude -p` session is resumed, the hook may defer the same call again. A prompt sent with that resume changes the outcome, because Claude answers it without the tool's result and doesn't run the call. Resume without a prompt until the hook returns `"allow"` or `"deny"`.